**Q: I cancelled a Datadog downtime with curl and the terminal printed nothing at all. How can I tell whether it worked, and how do I see what is still silencing my monitor?**

Empty output is expected, because `DELETE /api/v2/downtime/{id}` returns `204 No Content`. The datadog-api skill in Anthropic's claude-tag-plugins repository advises adding this to the curl command so the status code shows:

```
-w '\n%{http_code}\n'
```

To check what remains, call `GET /api/v2/monitor/{monitor_id}/downtime_matches`, which returns the active downtimes affecting that monitor. `GET /api/v2/downtime` lists downtimes and accepts the params `current_only` and `include=created_by,monitor`. The path `/api/v2/downtime/{id}` also supports `GET` to fetch one downtime and `PATCH` to update it.